**After turning off a kind of sharing, the list looks the same**

Your Claude Enterprise organization disables one kind of plugin sharing in its claude.ai settings, but the Plugins API still returns grants of that kind. They give nobody access for as long as the setting is off; the list simply does not reflect the setting's state. The API cannot edit them either, since the plugin's owner makes them in claude.ai for named members, a group, or every member. These grants on member-owned plugins are shares, listed by `GET /v1/organizations/plugins/{plugin_id}/shares`.